For identities and members on the LGM multichannel sales outreach platform, Claude has three tools available. Two are named as listing tools, `list_members` and `list_identities`, and one is named for saving an identity preference, `save_identity_preference`. Claude gets these tools from the La Growth Machine extension, whose marketplace listing also says that it can save AI-generated preferences.